A property-management firm uses a tenant-messaging assistant built on Claude and holds its own Google Cloud Storage bucket for safety data. After a busy month, the firm's analyst opens the bucket expecting a readable log of every conversation and finds only a few. She reports it to the vendor as missing data.

This can be the expected result under Enterprise Frontier Safeguards (EFS) on Claude Platform. A customer's own bucket receives Transcripts, the readable copies of prompts and responses, only for requests that lead to a Safety Case, the record that the customer's team reviews. A request that leads to no Safety Case produces no Transcript in that bucket. The vendor's developer can explain that the Transcripts will not serve as a full conversation history, and can compare the Transcripts present with the requests that led to Safety Cases.